A museum's audio-guide team has a shared note listing Claude API commands they copied from each other, and nobody can guess a new one without asking. The Anthropic CLI, `ant`, needs no such list, because all of its commands follow one pattern:

```
ant <resource>[:<subresource>] <action> [flags]
```

The resource comes first, an optional subresource is attached with a colon, the action follows, and flags come last. Two commands show the short and long forms:

```sh
ant models list
ant beta:sessions:events list --session-id session_01...
```

In the first, `models` is the resource and `list` is the action. In the second, `events` is a subresource of sessions, `list` is again the action, and `--session-id` picks the session. The `beta:` prefix appears there because sessions are a beta resource.